`ID`, inside `anthropic.BetaManagedAgentsModelConfigParams`, holds the model name for a Claude Managed Agents agent created from Go. The struct around it is the value of the `Model` field passed to the beta call `client.Beta.Agents.New`, so the name sits one level below `Model`. An agent called "GitHub Assistant" that runs on `claude-opus-5-6` is set up like this:

```go
agent, err := client.Beta.Agents.New(ctx, anthropic.BetaAgentNewParams{
    Name: "GitHub Assistant",
    Model: anthropic.BetaManagedAgentsModelConfigParams{
        ID: "claude-opus-5-6",
    },
})
if err != nil {
    panic(err)
}
```